**The `agent-building`, `agent-complete` and `tests-failed` labels**

`agent-building`, `agent-complete` and `tests-failed` are GitHub labels that the workflows of Anthropic's archived `riv2025-long-horizon-coding-agent-demo` depend on. If they don't exist, the workflows fail silently. They are created with the GitHub CLI, with `OWNER` and `REPO` replaced by the repository's own values:

```bash
gh api repos/OWNER/REPO/labels -f name="agent-building" -f color="FBCA04"
gh api repos/OWNER/REPO/labels -f name="agent-complete" -f color="0E8A16"
gh api repos/OWNER/REPO/labels -f name="tests-failed" -f color="D93F0B"
```